**Decision guide: where each part of a shared project goes**

Your team relied on a shared project in Claude for Government Web and now works in Claude Desktop connected to Claude for Government, which has no shared projects. Sort the project's contents by what they are, and keep to your agency's data-sharing policies as you move them.

**Instructions for a particular task: make a skill.** A skill teaches Claude one task your way and is reused after a single setup. The project's creator builds it by importing the project, accepting its instructions, making its files readable, and then sending the prompt from the docs page *Replace shared projects* inside the project, with any files teammates added attached.

**Reference files: use a shared folder.** Choose a OneDrive or SharePoint folder that everyone on the team can open. A connector is what lets Claude reach another service, and with Microsoft 365 connected, Claude can read and search the files each person can already open.

**Instructions needed in every conversation: keep a project copy.** A skill takes effect only when a task matches it or when you select it. If the instructions must be present every time, each person can keep their own copy of the project instead. The same docs page shows how.

| What the project held | Where it goes |
|---|---|
| Steps and rules for a task | A skill |
| Reference files | A OneDrive or SharePoint folder the whole team can open |
| Instructions for every conversation | A copy of the project for each person |